Organization model restrictions in Claude Code (Claude Enterprise plans, v2.1.187 or later) are the model blocks that admins set in the claude.ai admin console, and whether they apply depends on the credential in use. They take hold when a member signs in, and also when a member uses their own API key. They don't apply to organization-scoped credentials such as organization service keys, since those credentials aren't tied to any user.